**Is there an `approve()` method in the Python SDK?** I have a Claude Managed Agents session ID and the event ID of a call that's waiting, but I can't find how to say yes or no.

Approval is an event that you send to the session through `client.beta.sessions.events.send`. Both answers use the type `user.tool_confirmation`, with the waiting tool-use event's ID in `tool_use_id`:

```python
# Allow
client.beta.sessions.events.send(
    "sesn_011CZkZAtmR3yMPDzynEDxu7",
    events=[{
        "type": "user.tool_confirmation",
        "tool_use_id": "sevt_011CZkZbMpR8aS3Wtv5Yq2Ln",
        "result": "allow",
    }],
)

# Deny
client.beta.sessions.events.send(
    "sesn_011CZkZAtmR3yMPDzynEDxu7",
    events=[{
        "type": "user.tool_confirmation",
        "tool_use_id": "sevt_011CZkZcNqT9bT4Xuw6Zr3Mo",
        "result": "deny",
        "deny_message": "Do not create issues in the production project. Use the staging project.",
    }],
)
```

The agent receives `deny_message` in the rejection result. This works only for events whose `evaluated_permission` is `ask`, and any other event returns a 400 error. Managed Agents is in beta.